**Declared app icon for an MCP App**

A declared app icon is a developer's own icon that Claude can show for an MCP App, an interactive interface in a Claude conversation, instead of the connector's icon or the listing's logo. It can appear in the title bar in the side panel and in full screen. Where the panel shows views as tabs, it can appear on the view's tab. If the app has an entry point, it can also appear on the app's tile on the Artifacts page at claude.ai/artifacts. Declared icons aren't available in every organization or conversation.